**Why Replit built an agent for the whole development cycle**

Replit is an agentic software creation platform: a person describes an application in natural language, and an AI agent builds and deploys it, with no coding experience required. The agent runs on Claude through Google Cloud's Agent Platform. Anthropic's customer case study classifies Replit as a small software company in North America that uses the Claude Platform, with Google as its partner.

The case study frames the starting problem as uneven progress. AI had made writing code faster for developers, but the surrounding work stayed about where it was. Someone with no engineering background still could not get past setting up environments, configuring deployments, debugging across files or managing infrastructure.

Michele Catasta, President and Head of AI at Replit, described the people on the far side of that gap. "I'm approached by people who didn't even feel the permission to create software in their life," he said. They always had an amazing business idea, in his account, and now go from 0 to 1 completely in Replit.

Serving them required an agent that could own an entire development cycle: designing schemas, writing frontend and backend code, testing the result and fixing its own bugs. Such an agent in turn needed a model with enough reasoning depth to keep a complex project in working memory for hours at a time.

Catasta put the requirement this way: "We need a high IQ level in our agent." He compared models to a car engine, with Replit building the entire car around it, and argued that the power of the model is what makes the difference in removing the barrier of entry to coding.